After several rounds of rewording, a solo developer building a lease-summary tool wonders whether to keep editing her Claude prompt or finally pay for a larger model. Claude Academy's Introduction to Evals course ties the decision to the score. Keep changing the prompt and rerunning the eval while the score moves. When it stops moving short of your accuracy floor, the minimum score you require before using a model, the model lacks a capability, and only then is it time to upgrade. If her last edits still raised the score, she has more prompt work to do. If further changes leave it stuck below the floor, she moves to a bigger model. Since answers can vary between runs, she runs each setup two or more times before trusting a score.